**What does an item in `plugin_errors` look like when I validate a marketplace zip?**

In the reference example for Validate Plugin Marketplace Archive (`POST /v1/organizations/plugin_marketplaces/validate_archive`), an entry has three fields, `error`, `error_code` and `name`:

```json
"plugin_errors": [
  {
    "error": "error",
    "error_code": "marketplace_sync_plugin_missing_manifest",
    "name": "name"
  }
]
```

`marketplace_sync_plugin_missing_manifest` is one sample `error_code`, and the other two values are placeholders. The array holds one entry for each plugin that a synchronization into claude.ai would skip entirely, keyed by the plugin's name in `marketplace.json`. A skipped plugin makes the report's `valid` false. This endpoint is in the Plugins API, available to Claude Enterprise organizations only.